A hotel group has one Claude organization per brand under a parent organization. A Go developer at one of the brands tries to compare his brand's token use with a sister brand's, and the request returns an error.

In the Usage and Cost Analytics API (beta, header `anthropic-beta: analytics-usage-cost-2026-08-24`), the `organization_id` dimension and its filter are reserved for a parent organization's key. Every other caller gets an error, and that includes a key from his own brand. Reporting across child organizations takes a `read:analytics` key created at the parent organization level.

With that key, grouping by `organization_id` separates the brands, and the `organization_ids` filter selects some of them. The filter's spelling depends on the client:

- curl: `organization_ids[]`
- Go: `OrganizationIDs`
- Java: `organizationIds`
- PHP: `organizationIDs`
- C#: `OrganizationIds`